Tool-heavy tasks can get more done in one turn when they are sent as batch requests. A synchronous call to Claude's Messages API has a connection to keep open, while a request in the Message Batches API doesn't, and that difference lets the server-side loop iterate more times before stopping short. When a batched turn does stop short, its result carries the stop reason `pause_turn`.